Claude Platform on AWS covers all AWS commercial regions. That is one of the items that change in a migration from Amazon Bedrock, where availability is given by the Amazon Bedrock regions list in the AWS documentation. The same list applies to both Bedrock integrations for Claude: `bedrock-mantle` (the Messages API) and `bedrock-runtime` (the InvokeModel and Converse APIs).